**Q: I'm parsing update events for Claude Code managed-settings profiles from the compliance feed. Which fields tell me the profile and its version before and after?**

Look at three fields on the `org_claude_code_managed_settings_profile_updated` activity returned by the Claude API's `GET /v1/compliance/activities` endpoint:

- `profile_id` is a string with the tagged ID of the updated profile, in the form `cmsp_...`.
- `previous_version` is a number giving the profile's version immediately before the change.
- `current_version` is a number giving its version immediately after the change.

The activity can also carry an `attestations` array of objects, which is optional, so your parser should cope with its absence. The profile's settings document is not part of the record; it is referenced only through the ID and version.